**Q: Module initialization order is in the code already. I assume the claude-md-improver guidelines treat it as obvious and keep it out of CLAUDE.md?**

No, they recommend documenting it. The update guidelines of the claude-md-improver skill, part of Anthropic's CLAUDE.md Management plugin, list package relationships as content to add, on the grounds that this is "Architecture knowledge that isn't obvious from code." Their example records one module needing another to be initialized first, and import order mattering in a particular file:

```markdown
## Dependencies

The `auth` module depends on `crypto` being initialized first.
Import order matters in `src/bootstrap.ts`.
```

What the guidelines reject as obvious is different: a line such as saying that a `UserService` class handles user operations, which the class name already conveys.